**Q: Which tool version lets Claude Haiku 5.5 operate a computer? I'm on Google Cloud, if that matters.**

It does matter, and Google Cloud is one of the platforms affected. On Google Cloud and on the Claude API, computer use with Claude Haiku 5.5 needs the `computer_toolset_20260801` toolset. This counts as a breaking change for code written for Claude Haiku 4.5, so a computer-use setup that ran on the older Haiku can't be assumed to carry over with only the model changed. When you move it to Claude Haiku 5.5 on either of those two platforms, switch the computer-use configuration to `computer_toolset_20260801` as part of the same update.